**Q: With the Gamma plugin for Claude, I assume I need a finished, polished draft and it only applies formatting. Is that right?**

No, a finished draft is not what it asks for. Gamma's listing in the Claude marketplace says that it generates designed content from prompts or notes, so a written request or a set of notes is the starting material. On the design side, the listing names three features: smart layouts, customizable themes and AI visuals. In the listing's own words, Gamma "generates beautifully designed content from prompts or notes." The content in question can be a presentation, a document, a social media post or a website, all created directly from Claude.